Losing the roster by accident is the risk when trying to stop a Claude Managed Agents (beta) coordinator of type `multiagent_20261001` from inventing its own delegates. The broad switch, `subagents: {"type": "disabled"}`, blocks self-defined agents but also turns off the roster, the list of agents the developer chose. To preserve that list, apply the disabled value one level deeper. If dynamic workflows are on, a matching change is needed under `workflows`. Written as a setting path and value, the deeper change is:

```
subagents.inline_agents: {"type": "disabled"}
```